**When a request has to stand on its own**

A terse follow-up works inside a thread, where each reply builds on the previous one. Posting at the channel level is different, because a new message there opens a new conversation. Spell out what is required in that case, for example which metric to chart and over what time period. This distinction between thread replies and new channel messages describes how Claude Tag separates its conversations.